**Q: My Claude moderation prompt returns just a label, and I'd like better calls on borderline posts. Is there a prompting technique for that?**

Try chain-of-thought (CoT) prompting, which the Claude Cookbook recipe "Building a moderation filter with Claude" (published March 3, 2024) names as a technique that can enhance Claude's content moderation. Chain of thought means Claude breaks its reasoning into steps instead of giving only the final output. You get it by explicitly instructing Claude to lay out its process inside `<thinking>` tags. The recipe's CoT prompt, run on `claude-haiku-5-5`, includes this instruction:

```
First, inside of <thinking> tags, identify any potentially concerning aspects of the post based on the guidelines below and consider whether those aspects are serious enough to block the post or not. Finally, classify this text as either ALLOW or BLOCK inside <output> tags. Return nothing else.
```

The reasoning appears in the first set of tags and the verdict in the second.